**Design note: timing cache-breaking changes around compaction in a Claude agent**

**Context.** A long-running agent uses prompt caching and compaction, which summarizes the context once the prompt passes a token trigger. It starts at low effort and later needs two changes that break the cache: a switch to default effort and one added tool.

**Evidence.** Anthropic ran this pattern in August 2026 with an issue-triage agent on Claude Sonnet 5, using the 5-minute cache and an 80,000-token compaction trigger, priced at list prices.

| When the two changes were made | Cost per session |
| --- | --- |
| Mid-session, at requests 12 and 17 | $0.95 |
| On the request that triggered the first compaction | $0.92 |
| Together, on the first request after the first compaction | $0.75 |
| Never (default effort throughout) | $0.81 |

One request of difference matters. With the changes on the triggering request, the summarization pass could not read the 81,000-token context and wrote it to the cache, costing $0.21 where the same pass otherwise cost $0.04. The $0.75 arm came in below the no-change arm because of its early low-effort requests and second compactions in two no-change sessions, not because of caching.

**Decision.** Hold both changes and apply them together on the first request after compaction.

**Risk.** Low cost at the boundary does not guarantee acceptance. On November 9, 2026, Anthropic tested Claude Opus 5.5 and Claude Fable 5.2 on the Claude API with adaptive thinking, no caching, a 50,000-token trigger, and `prefix_mismatch_behavior` set to `"error"`. A reply holding a compaction block and then a thinking block was accepted when returned unchanged. Prefix checks on thinking blocks rejected it with a 400 error once a tool joined `tools` or the system prompt was reworded. Test the boundary request on the target model before relying on this design.